**Claude Tag model choice: plan availability**

Model choice in Slack belongs to Claude Tag, so it follows Claude Tag's availability. Team and Enterprise plans include it. The individual plans, which are Free, Pro, Max and Ultra, do not, and third-party deployments do not have it either. On an eligible plan, the set of Claude models a person may request is determined by their organization.